**An error that only Anthropic can address**

Victor administers a Claude for Government tenant. His cross-division spending feed stops, and the log shows a 403 error with the code `tenant_usage_keys_unavailable`. He is ready to spend the afternoon toggling settings and issuing replacement keys.

The feed relies on a tenant usage key, a beta key that reads usage and estimated cost across the tenant's organizations through the Analytics API. This particular code means that Anthropic has turned these keys off for the tenant. The step to take is to contact his Anthropic representative.

Victor should tell it apart from a similar code. A 400 error with `tenant_usage_keys_disabled` points to the tenant's own **Tenant usage keys** setting, which an administrator turns on under **Settings > Config** in the tenant admin portal. The 403 with `tenant_usage_keys_unavailable` reflects a change made by Anthropic.